**Letting a local program tell Claude Code where plugins are**

An IDE or other local command can supply Claude Code's plugin directory simply by printing it. The location is worked out again in every session, and the result takes effect with no restart needed. Setting `mode: "link"` means the directory is used where it sits. Claude Code gained this ability in release 2.1.229 under the name plugin marketplace `command` sources.